**Q: commerce-agents cards: which session data do they pull from, per role?**

In anthropics/commerce-agents, the server fills each UI component by joining facts from what tools returned in the session, and each role has its own places to join from. Shopping components use `ShoppingSessionState.seen_products`, the cart, or an order read. Merchant components use `MerchantSessionState.latest_snapshot`, `seen_series`, `seen_campaigns`, `seen_analyses`, `seen_listings`, and `seen_changes`.

One merchant hook does an extra check on wording. `enrich_change_preview` also removes text written by the model when its currency or weekday disagrees with the change record.